The treasurer of a community theater wants to show the board how the annual budget divides among nine spending areas. His first thought is a circle cut into slices.

The create-viz skill, which makes Python charts as part of Anthropic's Data Analyst plugin, points elsewhere for this case. It classes the question as part-to-whole composition, meaning how pieces add up to a total, and recommends a stacked bar chart or an area chart. Its guidance is to avoid pie charts unless there are fewer than 6 categories.

With nine spending areas, the treasurer's data is past that limit. If he pastes his figures after `/create-viz` without naming a chart type, the skill has Claude recommend from this guide and explain the choice briefly. A budget with five areas or fewer would fall within the exception for pie charts.